**A thread's own message box**

Each thread in a Claude Code project has its own message box, available when you open the thread in the Overview pane. A message typed there goes straight to that thread. The project conversation works differently: Claude decides where each message goes, and a follow-up reaches a given thread only when Claude matches it to that thread. Threads are the parallel sessions Claude starts for tasks, and Projects are in public beta on Pro, Max, Ultra, Team, and Enterprise plans.